Claude Sonnet was selected by the Base44 team as the default "creative center" of its app-building platform, according to Anthropic's case study. The team's technical reasons were the model's ability to understand intent from broad prompts, generate clean code with proper structure, and produce polished interfaces. Base44 is a multi-model platform, meaning that users can choose which AI model generates their app.